**Q: I believe the `mode` parameter on Claude Code's Task tool does nothing now, and that subagents just get the same permission mode as the session that started them. Have I got that right?**

You have. Claude Code 2.1.212 deprecated the Task tool's `mode` parameter, and from that release the parameter is ignored. By default, subagents inherit the permission mode of the parent session, which is the session that spawned them. Passing a value in `mode` therefore no longer sets a subagent's permission mode. If something you built depended on that parameter, expect the parent session's mode to apply by default instead.